**Fetching the first page of notices from a terminal**

For a quick look at Anthropic's most recent compliance review notices, put an Admin API key with the `read:compliance_review_cases` scope in the `ANTHROPIC_API_KEY` environment variable and run the curl command below. With no query parameters, it returns the first page, newest first, at the default page size of 20.

```bash
curl https://api.anthropic.com/v1/compliance/review/notices \
    -H 'anthropic-version: 2026-10-21' \
    -H "Authorization: Bearer $ANTHROPIC_API_KEY"
```

The endpoint behind this command is List Review Notices, part of the beta Compliance API on the Claude API.